Declaring a Claude API client in Java involves two class names, one on each side of the equals sign. In the Anthropic Java SDK, the right side does the construction, either through `fromEnv()` or through `builder()` followed by settings and `build()`, and both methods belong to `AnthropicOkHttpClient` from `com.anthropic.client.okhttp`. The left side names the resulting type, which is `AnthropicClient` from `com.anthropic.client`.

```java
import com.anthropic.client.AnthropicClient;
import com.anthropic.client.okhttp.AnthropicOkHttpClient;

AnthropicClient client = AnthropicOkHttpClient.builder()
    .fromEnv()
    .build();
```